**Writing a runbook for Safety Case reviewers: what's the cleanup step after CLI sign-in?** Some of them have other `ant` profiles, and some have none.

The runbook needs two branches. Both apply on Claude Platform after someone signs in with the CLI to read flagged messages through the Safety Cases API (beta, part of the Compliance API).

Reviewers who had another profile run this, then switch back to their previous CLI profile:

```bash
ant auth logout --profile flagged-messages
```

Reviewers with no other profile run this instead:

```bash
ant auth logout --all
```

The step matters because the sign-in made `flagged-messages` the active profile for every client on the computer. Its token only reads flagged messages, so other requests that use it fail.